A team building a coding tutor wants learners to type one request, such as "install a library, write a small script and run it," and see the whole job done. Their prototype hardcodes each sequence by hand.

Claude's bash tool (`bash_20250124`) suits this, because Claude can string commands together over several tool calls while the application runs each one. For a script that fetches a joke from an API, the sequence can go as follows:

1. Claude requests `pip install requests`.
2. It writes the file with a heredoc, an inline block of text opened by `cat > fetch_joke.py << 'EOF'` and closed by `EOF`.
3. It requests `python fetch_joke.py`.

The third command finds the script because the application runs everything in one persistent bash session. State carries over between commands, so a file written in one call exists for the following one.